Marisol runs a small catering company and spends her van rides wishing she could tell someone "sort this out" and get back to driving. She is wary, though, of software that might email a client or pay a supplier without checking first.

Claude Duet fits both needs. It is a research preview of Claude that you message the way you'd message a person, either by typing or by recording a voice message. It does the work in the apps you've connected and lets you know when something needs you. Claude Duet is designed to ask before it sends a message, makes a payment, signs a document, or deletes anything, so Marisol would be asked at those points. Access is by invitation, for Pro, Max, and Ultra plans in the US, India, Indonesia, Brazil, and Japan.